Now and then, the token endpoint of an electric-vehicle charging network refuses a brand-new agent token as "issued in the future." The same endpoint keeps no record of tokens it has already honored.

Each problem maps to a check for workload authorization grants in Claude Managed Agents (beta, by request), the short-lived JWTs that Anthropic exchanges for access tokens. The time rule is that the current moment falls between `nbf` (not before) and `exp` (expiry). Checking `iat`, the signing time, is the server's choice, and a server that does so should tolerate a few seconds of clock skew. That tolerance addresses the spurious refusals.

The replay rule concerns `jti`, the grant's unique ID. The authorization server must confirm that it has not already accepted a grant with the same `jti`.